**Q: Which AWS resources does Canopy's infrastructure step create, and is any of it tested?**

Phase 2a of the Canopy build plan, part of Anthropic's archived anthropics/riv2025-long-horizon-coding-agent-demo repository, has the agent define one AWS CDK stack. It contains a DynamoDB table using single-table design with GSIs (global secondary indexes), Lambda, an API Gateway HTTP API, an S3 bucket and CloudFront.

The stack does get tests, of two kinds: snapshot tests and fine-grained assertion tests. Verification runs those tests and then synthesizes the stack:

```bash
cd infrastructure && npm test && npx cdk synth
```

After that, the agent commits with the message "feat: add CDK infrastructure stack". This phase can overlap with Phase 2b, in which the backend Lambda handlers are written.